`output_tokens_details` is an object inside the `usage` part of a Claude Messages API response, and it holds `thinking_tokens`, the count of tokens that Claude spent thinking on that request. The field matters under adaptive thinking, where Claude picks its own amount of reasoning and no token budget is set. In this example response, `output_tokens` is 505 and `thinking_tokens` is 163:

```json
{
  "usage": {
    "output_tokens": 505,
    "output_tokens_details": {
      "thinking_tokens": 163
    }
  }
}
```